**Q: A teammate told me to get a "Developer API key" for Claude, but the Claude Console only shows me something called an "API key." Am I in the wrong place?**

You're in the right place. The Claude Console calls a Developer API key just an "API key," and it lists those keys on the **API keys** page. Both names refer to the secret you send with requests to the APIs that call Claude, such as Messages, Files, and Managed Agents.

The longer name separates it from the Admin API key, which manages and reports on an organization and can't call Claude. Developer API keys also come in types, including personal keys and service account keys. A service account is a named identity in your organization that isn't a person.